Owners chat for weeks with a dog-training app built on Claude Fable 5.1. To keep requests small, the backend swaps the early messages for a paragraph it assembles itself, then resends the last few turns with Claude's thinking blocks still in them.

Those blocks are no longer valid. Claude Fable 5.1 has preserved thinking: a prefix check compares each returned thinking block with the conversation that produced it. The app's paragraph took the place of the messages that the thinking followed, so the check fails.

This applies wherever the prefix check runs, whether or not the app uses on-demand compaction. The developer can have the Claude API write the summary (beta header `compact-2026-09-04`), which can keep that thinking valid. Otherwise, she removes the kept turns' `thinking` and `redacted_thinking` blocks, or sends `prefix_mismatch_behavior: "drop_block"` (beta header `thinking-binding-controls-2026-08-01`) on every request that includes them.